Hana runs a pottery studio. Her Wix site sells glazes and tools and also takes reservations for classes. Three jobs are waiting on her: writing messages for shoppers who leave items in the cart or have just bought, finding out whether her popup makes any difference, and offering classes to people who buy supplies.

All three appear in the description of WiX Stores Sales & CRO - Automations.app, a plugin in the Claude marketplace. Its listing says it can draft abandoned-cart and post-purchase flows for Wix Automations, measure popup lift, and plan Wix Bookings cross-sells. The verbs are specific: the flows are drafted, the lift from the popup is measured, and the cross-sells are planned. Hana's cart and after-sale messages match the first item, her popup question the second, and her class offer the third.